The account setup sequence for Claude Models on Google Cloud (Anthropic managed), the Claude API that Anthropic runs and you reach through a Google Cloud project, has four steps in this order:

1. Subscribe in Google Cloud Marketplace.
2. Enable two services on the project: `claude.googleapis.com` and `anthropic-managed-claude.cloudpartnerservices.goog`.
3. Set up the Anthropic organization.
4. Open the Claude Console and copy the workspace ID.

For each further project, run steps 2, 3 and 4 again inside that project.